At an engineering consultancy, the administrator has three requests on her desk. Senior engineers should have access to certain models that interns don't. One contractor needs a personal cap. The design team would rather share one monthly pot than have separate allowances.

Claude Enterprise has a control for each, as described in Anthropic's October 2026 announcement of the unified Claude experience, which joins Claude chat and Claude Cowork. Model entitlements set which models each role can use, which covers the engineers and interns. Spend limits apply at the organization, group, and member level, so the contractor can get a member-level limit. Pooled group budgets give a group one shared monthly amount to draw from, which fits the design team. A fourth control, Efficient mode, keeps the unified experience on Sonnet and Haiku models.